Pipe17, the order management platform behind the Pipe17 connector for Claude, gives admins a control over MCP (Model Context Protocol) access. An admin can turn off MCP access for an organization, and the setting is in Pipe17 itself. The connector's Claude marketplace listing states this alongside its description of signing in with a Pipe17 account.